**Fields of `FileMetadata`**

`FileMetadata` is the object returned by `client.files.retrieve_metadata(file_id)` in Anthropic's Files API. The CLAUDE.md of the Skills cookbook in anthropics/claude-cookbooks lists its eight fields as `id`, `filename`, `size_bytes`, `mime_type`, `created_at`, `type`, `downloadable` and `expires_at`. No `size` field exists, and using it raises `'FileMetadata' object has no attribute 'size'`.

```python
metadata = client.files.retrieve_metadata(file_id)
print(f"Size: {metadata.size_bytes} bytes")  # Use size_bytes, not size
```